Anthropic's MCP Server Evaluation Guide, in the mcp-builder skill, includes two verification steps that deal with state-changing actions. While solving the evaluation tasks with the MCP server's tools, the author flags any operations that require WRITE or DESTRUCTIVE actions. The author then removes every `<qa_pair>` that needs such operations. A `<qa_pair>` is the XML element in the evaluation file that holds one `<question>` and its `<answer>`.